After each weekly Zoom planning call, a construction project coordinator spends time writing up what was decided and who owes what. He asks a developer to automate both.

The Zoom plugin's AI Integration guide, in Anthropic's knowledge-work-plugins repository, has two example functions that call OpenAI's `gpt-4`. `generateMeetingSummary(fullTranscript)` runs after the meeting ends and sends the full transcript with this system prompt:

```javascript
content: `Summarize this meeting transcript. Include:
  1. Key discussion points
  2. Decisions made
  3. Action items with owners
  4. Follow-up needed`
```

A separate function, `extractActionItems(transcript)`, pulls out the tasks as structured data:

```javascript
content: 'Extract action items as JSON array: [{task, owner, deadline}]'
```

That second call sets `response_format: { type: 'json_object' }` and parses the reply with `JSON.parse`. The coordinator would get a four-part summary from one function and a task, owner and deadline for each item from the other.